**Q: I've set up other claude-for-legal plugins, and their cold-start interviews were about learning my organization. I assume the law-student one has the same aim?**

A: It has a different one. The cold-start-interview skill in the law-student plugin states its purpose by contrast with the rest of Anthropic's claude-for-legal repository: "The other cold-starts learn an organization. This one learns you." It then lists what it wants to find out: how you study, what you avoid, and whether you want to be pushed or scaffolded. The plugin's README makes the same point about the first run, saying it is about you and not an org, and naming your classes, bar jurisdiction and learning style as its subjects.